Omar, an IT manager at a consultancy, expected that listing his organization on staff laptops would block every other account. A consultant then logged in to a client's Team organization on claude.ai without being refused.

The laptops use `allowedAdminConsoleOrgUUIDs` in their managed settings (Claude Code 2.1.336 or later). With it, Claude Code refuses a sign-in to another organization that's managed in the Enterprise Admin Console. It doesn't refuse claude.ai logins, Claude Console logins, or API keys.

While a developer isn't signed in to Omar's organization, a login to a Team or Enterprise organization, or a login or API key of a Claude Console organization, can get that organization's server-managed settings. Claude Code 2.1.337 and later limit them if the organization is unlisted. The alternative, `forceLoginOrgUUID`, refuses other organizations, but it stops sessions that have `ANTHROPIC_API_KEY`, `ANTHROPIC_AUTH_TOKEN`, or `apiKeyHelper`.